A chess-coaching site tuned its game-analysis assistant to work hard on each position, configuring it with `{"id": "claude-opus-5-6", "effort": "high"}`. The developer now plans to try another model and wants to know whether that setting will travel with the switch.

In Claude Managed Agents, a `model` object supplied on an agent update replaces the stored one, and `effort` is the sole exception inside it. What happens to an omitted `effort` depends on the `id`. If the `id` is unchanged, the stored level is left alone, so `{"id": "claude-opus-5-6"}` keeps `high`. If the `id` changes, an omitted `effort` resets to the new model's default:

```
POST /v1/agents/{id}

{"model": {"id": "claude-opus-5-5"}}
```

After this request the agent uses the default effort level of `claude-opus-5-5`. To choose the level during a model switch, the developer includes `effort` in the same object.